# What an LLM gateway learns about a Claude Desktop user

When Claude Desktop signs a user in to an LLM gateway through an OpenID Connect (OIDC) identity provider such as Microsoft Entra ID or Okta, the provider issues a token made of claims, which are named facts about the user. Claude Desktop passes that token to the gateway verbatim. It adds no claims, removes none and rewrites none, so whatever the gateway knows about a user from the token came from the provider. An extra claim, such as `groups` for team-level budgets, has to be added on the provider's authorization server. A non-default scope is requested by setting `scopes` in `inferenceGatewayOidc`.

By default the app requests the scopes `openid profile email offline_access`. The resulting ID token carries the standard `sub`, `email` and `name` claims, along with whatever the provider supplies for the `profile` scope. Because that last part depends on the provider, inspect a real token: take the `Authorization: Bearer` value that reaches the gateway and base64-decode its middle segment.

The gateway must pick one claim as the key for its user record. Email is a poor key because addresses and names change. The provider's immutable user ID keeps the record attached to the same person:

| Provider | Claim to key on |
|---|---|
| Microsoft Entra ID | `oid` |
| Okta and most other OIDC providers | `sub` |

Records can be created ahead of time with that value as the user ID. A gateway with no existing user records to preserve can instead create them at first sign-in. In LiteLLM, that means adding `user_id_upsert: true` under `litellm_jwtauth` while leaving the token-validation settings in place.